**Q: We run two Linked billing apps, each with its own service account. How do I tell a broken credential from a credential that belongs to the other app?**

The status code separates them, and it means the same thing on the status check (`GET /v1/user_profiles/{id}`) and the unlink endpoint (`POST /v1/user_profiles/{id}/unlink`).

A `401` points at the credential itself: it's missing or invalid, or its federation rule doesn't grant the `workspace:developer` scope. A `403` points at the caller: it isn't the operator service account of the app named in `oauth_app_id`. Sending one app's token with the other app's client ID produces that `403`. The right account also gets a `403` if its token is limited to one session. Linked billing is part of Claude Platform OAuth, a Beta Service.